Marisol maintains a payments service and keeps six chat windows open, one per bug, with a spreadsheet to remember which window holds which fix. She wants one place to drop work and something else to do the bookkeeping.

A Claude Code project fits. Projects are in public beta on Pro, Max, Ultra, Team, and Enterprise plans. A project is one coordinating conversation plus the threads it starts, where a thread is a separate session doing one piece of work. The project conversation is a single long-running session in which Claude acts as the Project coordinator: it takes what Marisol sends, decides what becomes a thread, and tracks every thread it started.

The coordinator's view has a limit. It sees what the threads report back to it, not every step they take along the way.